"Show users the exact plan the agent wrote" is a ticket on a genealogy service's board. The agent checks hundreds of parish records in parallel, and the designer wants its script and its start and stop commands on screen.

Claude Managed Agents (beta) doesn't show those to a client. In a dynamic workflow run, a many-agent job that the agent writes and starts itself, the client sees neither the workflow nor the agent's calls that start and manage runs. The run is followed only through its events.

Those events still support a useful screen. `workflow_run.created` carries the run's `name`, its `description` (`null` when the workflow gives none) and its declared `phases`, each with an `id`, `name` and `description`. `workflow_run.phase_started` carries a `workflow_run_phase_id` but no name, so look the id up in `phases` and fall back to showing the id.